**When the listing keeps matching nothing**

A developer at a music-lessons marketplace has connected a Google Cloud bucket to her Claude workspace and sent a few harmless test prompts. She guessed at a folder name, and `gcloud` found nothing there.

With customer-owned storage in Enterprise Frontier Safeguards (EFS, in beta), Sealed Safety Data arrives in Cloud Storage under `<organization_id>/safeguards-data/slab/`. Build the path from the `bucket_name` and `organization_id` that you gave your apply command:

```bash
gcloud storage ls gs://acme-claude-retention/8a3f2c1e-5b7d-4e9a-a1c6-2f4e8d0b7c35/safeguards-data/slab/
```

Here `acme-claude-retention` is the bucket name, and the segment after it is the organization ID. If the command still stops with "One or more URLs matched no objects." after test requests with no sensitive data, contact your Anthropic account team. An **Active** label in the Claude Console doesn't settle the question, because it can show before objects arrive.